`virtual-agent/web` is a skill in the Zoom plugin, a partner-built Claude plugin kept in Anthropic's knowledge-work-plugins GitHub repository. Its title is "Zoom Virtual Agent SDK - Web", and it covers the Zoom Virtual Agent SDK for web embeds. The skill's description names four uses: launching chat by campaign or entry ID, event-driven controls, user context updates and CSP-safe deployment, where CSP means Content Security Policy. The frontmatter of its SKILL.md file begins:

```yaml
name: virtual-agent/web
description: "Zoom Virtual Agent SDK for web embeds. Use for campaign or entry ID chat launch, event-driven controls, user context updates, and CSP-safe deployment."
```